**`workspace:developer` versus `workspace:inference`: where do they overlap, and where do they split?**

Both are Workload Identity Federation scopes, set as `oauth_scope` on a federation rule, and both apply only in the rule's workspace.

The shared ground is Messages (streaming and token counting included) and Models. A token with either scope can call those.

They split on breadth. `workspace:developer` reaches every non-administrative Claude API endpoint in the workspace, which brings in Managed Agents and their sessions, Files, and Skills. `workspace:inference` stops at the inference endpoints: Messages, Models, and the OpenAI-compatible chat endpoint. A call outside the token's scope, such as a Skills request on an inference token, returns HTTP 403.